Ruth, a freelance integration developer, doesn't mind retyping her server list, but she is tired of signing in again after each container run. Her idea is to mount just the one file that holds the credentials from her host and leave everything else disposable.

For the MCP Inspector in Docker, that shortcut is the wrong approach. Its secrets file, `secrets.json`, should not be bind-mounted on its own, for two reasons: the Inspector doesn't recognize it as durable, and the file can't be replaced atomically. Ruth mounts a volume on the whole directory instead:

```bash
docker run --rm -p 127.0.0.1:6274:6274 \
  -v mcp-inspector-data:/home/node/.mcp-inspector \
  ghcr.io/modelcontextprotocol/inspector
```

Secrets then go to `secrets.json` on that volume and survive a restart. The file is plaintext until she provides a key through `MCP_INSPECTOR_SECRET_KEY_FILE`.